A video team lead at an agency is deciding whether an editing add-on covers the path from raw footage to delivery, and he wants the exact names of what it exposes to Claude. The Descript plugin for Claude publishes a tool list in its marketplace entry. The editing, import and export tools on it include:

```
prompt_project_agent
transcribe_audio_video
import_media
import_drive_media
import-claude-motion-from-url
create_social_clips
publish_project
export_transcript
export_timeline
```

Three names begin with "import" and two with "export." One spelling detail matters when he copies them into his notes: `import-claude-motion-from-url` uses hyphens, while the other eight use underscores. The entry gives the tools by name only, and users direct the plugin by describing what they want.